To get `cache_control` onto the `tools[]` entry that represents your desktop, set it where you construct the toolset. With the Anthropic TypeScript SDK, you pass your `BetaAbstractComputerToolset20260801` subclass instance to the beta tool runner, or its `toJSON()` output to `client.beta.messages.create()`, and it becomes one `computer_toolset_20260801` entry. The constructor option that adds the `{ type: 'ephemeral' }` value to that entry is named `toolConfigs`.

```ts
import type { BetaComputerToolsetOptions } from '@anthropic-ai/sdk/helpers/beta/toolsets';

const options: BetaComputerToolsetOptions = {
  confirm, // your approval callback
  toolConfigs: { cache_control: { type: 'ephemeral' } },
};
```